Henrik administers Slack for a publisher with separate workspaces for books and magazines. He has three requests on his desk: a house style instruction for everyone, a catalog connector for the books side only, and a special instruction for one private channel planning a launch. He wonders whether Claude's settings can be aimed that precisely.

Claude Tag, the second generation of the Claude app in Slack, handles this with scopes. A scope is one of three levels that Claude's settings can target. The broadest is all of Slack, represented by the **Slack** page, which is the organization-wide root. The middle level is one Slack workspace. The narrowest is one channel, and that channel can be public or private. Henrik's list maps cleanly: house style goes to all of Slack, the catalog connector to the books workspace, and the launch instruction to the private channel.